**Q: A colleague told me that sending a file and uploading a file in Zoom Team Chat are covered by different OAuth scopes. True?**

Your colleague is correct. Both are write scopes, but the resource names differ. In the granular scope reference of the Zoom plugin in Anthropic's knowledge-work-plugins repository, "Send a chat file" needs `team_chat:write:message_files`, and "Upload a chat file" needs `team_chat:write:files`.

The other two file endpoints use the singular resource `file`. Getting file info takes `team_chat:read:file`, and deleting a chat file takes `team_chat:delete:file`.

Each of the four scopes has a variant with `:admin` appended, such as `team_chat:write:message_files:admin` for sending and `team_chat:write:files:admin` for uploading.